**The people watching our data-migration agent aren't engineers, and they want updates in plain language. Is there a way to shape what Claude Opus 4.8 reports mid-task?**

Yes, and it is done in the prompt. When the length or contents of the user-facing updates from Claude Opus 4.8 are not well calibrated to your use case, explicitly describe what the updates should look like and provide examples. For your audience, that could read:

```text
Write each progress update as one plain-language sentence that says what is finished and what comes next.
Example: "Customer records are copied, and order history is next."
```

Claude Opus 4.8 already gives regular updates throughout long agentic traces, so the description and the examples are there to set their length and content.